**Fact-check: a draft recap of Anthropic's April 15, 2024 Consumer Terms of Service changes**

A writer drafted five sentences about the revision of Anthropic's Consumer Terms of Service that took effect April 15, 2024. Each one needs a correction.

*Draft: "Claude rewrote the terms."* This overstates Claude's part. Anthropic did the reorganizing and simplifying, with the goal of making the terms easier to understand, and it had some help from Claude.

*Draft: "'Providers' now means Anthropic's service providers."* The list is incomplete. The updated definition of "Providers" included Anthropic's affiliates, licensors and distributors along with its service providers.

*Draft: "Providers benefit from every clause in the terms."* Narrow this claim. The revision clarified that Providers are intended third-party beneficiaries of specified disclaimers and limitations of liability.

*Draft: "Anthropic will always update its software automatically."* Change "will always" to "may". The clarified terms on software updates said that Anthropic may offer automatic updates, so that users can have the latest version of its software.

*Draft: "Anthropic's software is open source."* That is a different statement from the one Anthropic made. The revised terms said that Anthropic's software may include open source software, and they set out how open source license terms interact with the Consumer Terms of Service.